The Cobrowse tab is where a developer finds the keys needed to set up cobrowsing with Zoom. Reaching it starts in the Zoom Workplace account: the menu path **Advanced** > **Zoom CPaaS** > **Manage** leads to the SDK account web portal, and clicking **Build App** comes next. That route yields the SDK credentials for the Zoom Cobrowse SDK, per the Zoom plugin's cobrowse get-started guide.